**Our modelers produce good results, but finance and leadership can't read the raw output. Does Optilogic for Claude help with that, and can it handle many scenarios at once?**

Optilogic's Claude Marketplace listing addresses both points. For volume, it says Optilogic can compare multiple scenarios and run sensitivity analysis at scale, with output and critical insights auto-generated. Sensitivity analysis means checking how results change when inputs change. For communication, the listing says Optilogic can translate optimization model outputs into decision-ready formats, and it names three audiences for them: planners, finance and executives. The finance and leadership readers that you mention are among the groups that Optilogic says those formats are meant to serve.